**My Zoom API calls are acting up in two ways. Sometimes I get an error code I don't recognize, and sometimes my token refresh misbehaves. Does the Zoom plugin's REST API skill have somewhere to look these up?**

Yes, and your two problems fall in different files. The `build-zoom-rest-api-app` skill, part of the partner-built Zoom plugin in the anthropics/knowledge-work-plugins repository, has two troubleshooting guides. For the unfamiliar code, open Common Errors (`troubleshooting/common-errors.md`), which covers HTTP status codes, Zoom error codes and the formats of error responses. Token refresh belongs to Common Issues (`troubleshooting/common-issues.md`), a guide that also addresses rate limits, pagination pitfalls and other gotchas.